**Our backend is Go, with some Ruby and PHP. I can't find a memory helper class for Claude in those SDKs. Can I ship Anthropic's example code as it is?**

Not without changes. Neither the Go SDK nor the Ruby SDK has a helper for Claude's memory tool, so their examples run the tool-use loop directly: execute each requested operation, return the result, and send the conversation back. PHP takes another route and wraps your handler closure in its generic `BetaRunnableTool`.

All three examples keep data in an in-memory store built for demonstration, and those stores skip path validation. Before production, replace the store with your own storage and add validation that rejects any path outside `/memories`.